Halfway through a long pairing session in Claude Code, a senior engineer is joined by an intern and wants Claude to start teaching as it works. She hesitates, assuming she must quit and begin a new session for a different style of reply.

No restart is needed. The `outputStyle` setting selects an output style, a saved set of instructions that changes Claude's role, tone and output format. When the key changes during a session, Claude uses the new style starting with the next message. She edits a settings file such as `.claude/settings.local.json`:

```json
{
  "outputStyle": "Explanatory"
}
```

The next message she sends is handled in the built-in Explanatory style, which adds educational insights between tasks. When the intern leaves, she can change the key again in the same way.